**GitHub repository requirement for Anthropic's directory**

Anthropic's directory reads plugins from repositories on github.com. A plugin, which is a folder packaging skills, MCP connectors, commands, and agents, therefore has to be pushed to a GitHub repository if you want it listed. Visibility matters too: the repository must be public before the listing goes live. Start by creating an empty repository on github.com, then push the plugin folder to it.